**Q: I assumed the Claude API's key listing takes something like `page=2` or an offset. Why can't I find that option?**

The endpoint doesn't use page numbers or offsets. List API Keys (`GET /v1/organizations/api_keys`, in the beta organization section of the Claude API reference) uses cursor pagination, where a cursor is the ID of an object that marks your position in the list.

Two optional query parameters take a cursor. Give `after_id` an object ID and you receive the page of results that comes immediately after that object. Give `before_id` an object ID and you receive the page immediately before it.

```bash
curl "https://api.anthropic.com/v1/organizations/api_keys?after_id=apikey_01BcDeFgHjKmNpQrStUvWxYz" \
    -H 'anthropic-version: 2026-10-21' \
    -H "Authorization: Bearer $ANTHROPIC_API_KEY"
```

The response's `first_id` and `last_id` fields supply IDs that you can use as these cursors.